**Q: Where's the workspace management screen? Using Claude Models on Google Cloud (Anthropic managed), need to add one workspace and retire an old one.**

It's in the Claude Console, at **Settings > Workspaces**. To get there, click **Open Claude Console** on the Claude page in the Google Cloud console. Of the three predefined IAM roles, only `roles/claude.admin` on the project lets you open it.

That one page handles the workspace tasks for Claude Models on Google Cloud (Anthropic managed). You can create additional workspaces, rename or archive existing ones, and look up each workspace's ID, which starts with `wrkspc_`. The exception is the Default Workspace that setup created: if that's the old one you want to retire, it can't be archived or renamed.